**I just moved a workspace onto our own bucket for Enterprise Frontier Safeguards. Is Anthropic Human Review off right away?**

Not necessarily. With Enterprise Frontier Safeguards (EFS, in beta), turning off Anthropic Human Review for a workspace on customer-owned storage, meaning a bucket in your own cloud account, can take up to 2 hours. To check, go to the Workspaces page in the Claude Console and open the workspace's side panel. Review is off when **Case review by** reads **My organization**. If the field doesn't read that, contact your Anthropic account team before you send real traffic to the workspace. Under EFS, reviewing Safety Cases is your own team's job.